**Questions and Answers on Picsart Media Studio**

**What is Picsart Media Studio, and how does it present itself?**
It is a plugin in the Claude marketplace on claude.com for creating, editing and rendering videos and images in Claude. Its tagline is "Turn your clips and photos into finished videos."

**Can a project begin from a template?**
Yes, the plugin has built-in templates, and starting from one is a use named on its listing. The example prompt reads: "Use the end-card template to make a spring sale outro with a 'Shop now' button."

**Which listed tools have "describe" or "analyze" in their names?**
Those are `picsart_media_describe_scene_template`, `picsart_media_describe_video` and `picsart_media_analyze_audio`.

**Do any tool names mention layouts or contact sheets?**
Layouts appear in `picsart_media_diff_layouts` and `picsart_media_layout_lint`. The tool list also has `picsart_media_contact_sheet`.

**Are fonts named among the tools?**
Two entries refer to them, `picsart_media_discover_fonts` and `picsart_media_list_fonts`.

**Which tools are named for importing?**
The listing shows `picsart_media_import_figma_paint` and `picsart_media_import_svg_path`. The first names Figma paint, and the second names an SVG path.

**What do the "get" tools name?**
Three tools use that verb: `picsart_media_get_capabilities`, `picsart_media_get_recipe` and `picsart_media_get_scene_schema`. A further entry with "scene" in its name is `picsart_media_expand_scene_ref`. A scene is the editable result that the plugin produces from a plain-language request.